**Non-blocking listing of message batches, Anthropic Java SDK. Minimal example?**

Request the first page through `client.async()`, then subscribe to its auto-pager:

```java
import com.anthropic.models.messages.batches.BatchListPageAsync;
import java.util.concurrent.CompletableFuture;

CompletableFuture<BatchListPageAsync> pageFuture = client.async().messages().batches().list();

pageFuture.thenAccept(page -> page.autoPager().subscribe(batch -> {
    IO.println(batch);
}));
```

The asynchronous `list()` call gives you a `CompletableFuture<BatchListPageAsync>`. Once it completes, `autoPager()` returns a `com.anthropic.core.http.AsyncStreamResponse`, which differs from the Iterable that the synchronous client provides. You consume it with `subscribe`, and your lambda receives the batches one by one while the SDK fetches more pages as needed. To handle errors or completion as well, subscribe with an `AsyncStreamResponse.Handler` or chain `onCompleteFuture()`.